A reviewer at a car-sharing cooperative reads a colleague's pre-install script and notices that it inspects only one container image, and only its signature. The script guards the software that connects claude.ai to a fleet-availability MCP server.

Verifying a Claude Enterprise MCP tunnel release covers three artifacts, each referenced by its digest:

```
us-docker.pkg.dev/anthropic-public-registry/charts/tunnel@<chart-digest>
us-docker.pkg.dev/anthropic-public-registry/images/tunnel-gateway@<gateway-digest>
us-docker.pkg.dev/anthropic-public-registry/images/tunnel-client@<client-digest>
```

The first is the Helm chart, the second is the proxy image, and the third is the tunnel client image. Each one gets two checks with cosign 3 or later. `cosign verify` checks the signature, and `cosign verify-attestation --type slsaprovenance1` checks the provenance. That makes six checks in all, so the colleague's script is missing five. The digests that fill the placeholders come from the MCP tunnel releases page rather than the registry.